**Why the full 14-cell × 3-trial tau2-bench sweep usually gets cut off**

Fourteen cells (model, thinking and effort combinations) run over three trials will usually not complete within 10 minutes, although something smaller, such as a single model at low concurrency, might. Ten minutes matters because running in the background does not lift the limit. The eval-audit-and-sweep skill's `tau2-bench.md`, published by Anthropic for the "Picking the Right Model" workshop, identifies that limit as the Bash tool's hard timeout.